**My agent needs an internal API via bash and a ticket system via MCP, both on private addresses. One setup for both?**

They take different paths in Claude Managed Agents (beta). A self-hosted sandbox solves the first: bash, the file tools, and any custom tools served by your worker (the program that carries out tool calls on your machines) run inside your network, so they can reach services that aren't publicly routable.

It doesn't solve the second, because Anthropic, not the worker, connects to the agent's MCP servers. For a private MCP server you can use an MCP tunnel, which works with a cloud environment or a self-hosted sandbox. MCP tunnels are in research preview, need an access request, and are available only on the Claude API.